Thinking blocks, which hold Claude's reasoning, have to go back to the Claude Messages API unchanged when a tool loop returns a result. In Python, the way to achieve this is to record the entire response first and the tool results second, where `results` is the list of tool result blocks:

```python
messages.append({"role": "assistant", "content": response.content})
messages.append({"role": "user", "content": results})
```

The first line preserves the thinking, because it reuses `response.content` as received.